**Q: My project uses prebuilt Python wheels and a few Ruby gems with native extensions. Which build should I pick for Claude Code cloud sessions? The one that works on my own machine?**

Pick the x86_64 Linux build, even if your computer uses something else. An Anthropic-hosted Claude Code cloud session runs on a virtual machine with Ubuntu 24.04 on x86_64, and your local operating system and CPU architecture don't change that. Whenever a dependency provides precompiled binaries, as your wheels and native-extension gems do, use the x86_64 Linux variant so that it matches the VM.

This advice is for Anthropic-hosted environments. Sessions routed to a self-hosted environment run on your organization's own runners, with the tools from your runner image.